**My GitHub token needs replacing. Do I have to start a new agent session?**

*I attached a repo to a Claude Managed Agents session, and now I need to swap the token it uses. I assumed the token was fixed once the session existed.*

It isn't fixed. In the Claude API's Managed Agents beta, you rotate a session resource's token by calling Update Session Resource, `POST /v1/sessions/{session_id}/resources/{resource_id}`, with the replacement in the body:

```json
{ "authorization_token": "ghp_exampletoken" }
```

Put your session's ID and the repository resource's ID in the path. Rotation has one limit: currently only resources of type `github_repository` support it. Your attached repo qualifies, while file resources and memory store resources currently do not support token rotation.